A user in a long chat may step away for ten minutes, and a side-agent in an agentic workflow may need more than 5 minutes to finish. In both situations the gap between Claude API requests exceeds the default 5-minute cache lifetime yet stays under an hour. That range of reuse is what the 1-hour prompt cache fits best, and a request turns it on by adding `"ttl": "1h"` next to `"type": "ephemeral"` in `cache_control`.